Every parish using a church-bulletin drafting tool has been unlinked in the Claude Console after the tool's billing identity was archived. The volunteer developer now needs a working replacement. The tool uses Linked billing (beta, Claude API), which charges each parish's own Claude organization, and the identity is the app's operator service account.

1. Create another service account and its federation rule, which lets the back end call the Claude API as that account. It must be a member of the app's default workspace.
2. On the app's **Client authentication** tab, click **Change** under **Operator service account**, select the new account, and click **Change service account**.
3. Confirm that the back end authenticates as the new account, then wait a few minutes.
4. Have someone with the Admin or Billing role at each parish link again with the existing user profile.
5. Store the new connection ID and OAuth tokens over the old ones.